# Message Threads: a short-lived server copy with a limited scope

A message thread is a conversation that the Claude Messages API holds on the server for a brief period, so that later requests to `POST /v1/messages` carry only the new messages. The feature is in beta. Each request of a thread includes the `thread` field and the header `message-threads-2026-08-12`. It is unrelated to session threads in Managed Agents.

## How the copy is held

The stored conversation lives in memory and is encrypted under a key that the server manages. The API never writes it to durable storage, and it deletes the thread no more than 1 hour after its last use. These properties do not make the feature ZDR eligible: message threads are not. The ineligibility stays with this one feature, though. An organization that uses message threads keeps its use of other ZDR eligible features exactly as before.

## What falls outside the scope

Four API capabilities cannot be combined with a thread:

- Message Batches
- token counting
- compaction
- context editing, apart from `clear_thinking_20251015` with `keep: "all"`

Two kinds of organization are also unsupported: those with HIPAA readiness enabled and those with Inference hooks enabled.

## Measuring a threaded conversation

The lack of token counting support has a simple workaround. A continue request holds only the latest messages and omits `system` and `tools`, so it is the wrong thing to measure. Take your own copy of the full conversation, add the `system` prompt and the `tools`, and count that. Because a thread is best-effort and may need to be rebuilt at any time, an application already has to keep such a copy.